**Do `client_tool_results` and `server_tool_results` have different shapes? I assumed so, since one is about custom tools and the other is about web_search and web_fetch.**

They have the same four nested attributes. In the `anthropic_beta_bedrock_agent` data source of the Anthropic Terraform provider, which reads a Managed Agents agent on Amazon Bedrock, both sit under `tools.agent_toolset_20260401.configs.web_fetch.url_sources`, the block describing which sources contribute URLs that web_fetch may fetch. Each contains the read-only attributes `all`, `except`, `none` and `only`. The `all` and `none` attributes have no documented fields of their own, while `except` and `only` each hold a `tools` list. The difference lies in coverage: `client_tool_results` applies to custom tools' results, and `server_tool_results` applies to web_search and web_fetch results.